**`workspace_id` with a personal or service account key**

`workspace_id`, set in the Anthropic Terraform provider block on the Claude API, lifts one restriction on a personal or service account key scoped to the organization. Without it, that key can't manage Claude Managed Agents resources; with it, the limit doesn't apply.

```hcl
provider "anthropic" {
  organization_id = "00000000-0000-0000-0000-000000000000"
  workspace_id    = "wrkspc_00000000000000000000000"
}
```

Managing workspaces with such a key has its own condition: the key's user or service account needs the admin organization role.